**Where the cookbook covers subagents, hooks and memory**

Coordinating several agents through subagents, and governing their work with hooks and custom commands, are topics for developers who have moved past a single simple agent in `claude_agent_sdk` (Python). The Claude Cookbook's agent SDK tutorial series teaches both in one place, alongside memory, output styles, planning mode and architectures described as enterprise-ready. As of September 12, 2025, that place was the second of the three notebooks, numbered 01 and named Chief of Staff.